Claude's memory has a set of exclusions that apply even when you explicitly ask it to remember something. Government ID numbers, criminal history, financial account numbers and immigration status are among the kinds of information it never saves. These differ from sensitive topics such as health or politics, which users can opt in to storing. When Claude can't save a detail because it falls into a never-saved category, it tells you so.